Last week the IT team at a software vendor connected its sign-in directory to Claude Enterprise. Since then, a Slack bot that handles staff requests through the Admin API has been logging 400 errors on calls that used to succeed.

With single sign-on (SSO), which write fails depends on what the identity provider controls:

| What the identity provider does | Setup | Call that returns 400 |
| --- | --- | --- |
| Provisions users automatically | JIT or SCIM | Invite creation |
| Manages roles | Advanced SSO or advanced SCIM provisioning | Role updates |
| Manages membership | SCIM provisioning | Member removals |

A vendor on SCIM provisioning, for example, gets 400 on both invite creation and `DELETE /v1/organizations/users/{user_id}`. The bot's developer should find out which setup IT chose and turn off the commands that it blocks. Reads keep working under every mode.